**Checking, changing or ending someone's access to a Claude project**

When a teammate no longer needs a shared Claude project, the project creator can cut off access by clicking that person's current role and choosing "Remove access." Finding out who has access, and at which permission level, takes a look at the project's sharing menu. Selecting a new role for a member in that menu changes their permissions. Shared projects exist on Team and Enterprise plans.